A data operations specialist is setting up an equity research desk and asks which outside feeds the chart step will need, beyond the team's own research and spreadsheets. For Task 4 (Chart Generation) of the initiating-coverage skill, in Anthropic's financial-services repository, two charts rely on external market data. Chart 01, which belongs to the Investment Summary group, needs historical stock price data from providers such as Yahoo Finance or Bloomberg. Chart 34, in the Valuation group, needs historical valuation multiples, which feed the historical trend charts. Both are among the 25 required charts, and the skill's checklist before starting includes confirming that external market data sources can be accessed.